**Q: `.run()` vs `.handleItem()` on the Anthropic TypeScript SDK's environment worker?**

Both belong to `client.beta.environments.work.worker(...)`, the worker for self-hosted environments. `.run()` is the long-lived form for your own poller process. The client authenticates with the environment key, and an abort signal fires on SIGTERM:

```ts
import Anthropic from "@anthropic-ai/sdk";

const environmentKey = process.env.ANTHROPIC_ENVIRONMENT_KEY!;
const client = new Anthropic({ authToken: environmentKey });
const ctrl = new AbortController();
process.once("SIGTERM", () => ctrl.abort());

await client.beta.environments.work
  .worker({
    environmentId: process.env.ANTHROPIC_ENVIRONMENT_ID!,
    environmentKey,
    workdir: "/workspace",
    signal: ctrl.signal,
  })
  .run();
```

`.handleItem()` is the per-item form. It reads the `ANTHROPIC_*` environment variables and services the one work item that something else already claimed. In the claude-quickstarts Vercel demo, `runner/runner.mjs` uses `.handleItem()` after the Vercel Function has claimed the session.